**Q: An admin changed what a plugin's CLI is allowed to do. How do I work out from the Compliance API which plugin and which operation they touched? One record has an asterisk as the op.**

The activity is `cli_plugin_exec_policy_updated`, returned by `GET /v1/compliance/activities` when an admin sets or clears the per-op permission ceiling for a plugin CLI. These fields locate the change:

- `cli_name`: the CLI name as declared by the plugin manifest
- `marketplace_id`: the marketplace that owns the plugin
- `plugin_id`: the plugin's ID
- `plugin_name`: the plugin's name within its marketplace
- `op_name`: the name of the op

An `op_name` of `'*'` is the per-CLI default, so your asterisk record concerns the CLI's default setting and not one named op.